Follow the tokens through an AKS pod that reaches the Claude API by way of Microsoft Entra. The first is the projected Kubernetes service account token, found in the file that `AZURE_FEDERATED_TOKEN_FILE` points to. The pod sends it to `https://login.microsoftonline.com/<TENANT_ID>/oauth2/v2.0/token` under a federated `client_credentials` grant and receives the second, an Entra-issued access token. Only this second token goes to the Anthropic SDK, where it serves as the identity token. These two steps make up the two-hop exchange of Entra Workload Identity in Workload Identity Federation.